**Where to copy the `forceLoginOrgUUID` key and value**

The **Allow only this organization with device management (MDM)** row shows the **Key** and **Value** that administrators copy into a Claude Desktop managed profile. Find it at **Organization settings > Desktop 3P > Connection**, under **Desktop sign-in**. The key is `forceLoginOrgUUID`, which limits standard Claude Desktop sign-in to an organization, and the value is the Claude organization's ID. Don't confuse that value with `deploymentOrganizationUuid`, which is a UUID that you generate yourself.